# Runbook: filling in a new federation rule for a batch namespace

Use this procedure when jobs in a Kubernetes namespace named `batch` need Claude API access through Workload Identity Federation. A federation rule determines which JWTs from a registered identity provider (the federation issuer) earn an Anthropic access token for a service account. The issuer and the service account should already exist in the Claude Console.

1. **Pick a qualifying matcher.** At least one of `subject_prefix`, `claims`, or `condition` is mandatory. Choose `claims` for a map of exact claim values, or `condition` when the logic needs a Common Expression Language (CEL) expression. You may add an exact `audience`, but it cannot be the rule's only matcher.

2. **Check the end of the subject string.** To admit one workload, enter its full subject, such as `system:serviceaccount:batch:indexer`, which is matched exactly. To admit the namespace, enter `system:serviceaccount:batch:*`, since only a trailing `*` produces a prefix match.

3. **Select the target.** This is the service account (`svac_...`) that matched JWTs map to.

4. **Confirm the scope.** Left alone, `scope` is `workspace:developer`, equal to the access of a workspace API key. When a rule is created from a product's own flow, that product may lock the scope. Rules made in the MCP tunnels create-tunnel modal, for instance, are scoped to `workspace:manage_tunnels`.

5. **Set the lifetime.** `token_lifetime_seconds` is 3,600 by default, and the allowed range runs from 60 (one minute) to 86,400 (one day).

The settings for this namespace, with a 15-minute token:

| Setting | Value |
|---|---|
| `subject_prefix` | `system:serviceaccount:batch:*` |
| `scope` | `workspace:developer` |
| `token_lifetime_seconds` | `900` |